After Claude classifies a repair request, a bicycle-shop booking system looks up free workbench slots in its database, inside the callback chained to the async result. Those lookups wait on the database while holding the threads that also process Claude's responses.

Blocking callbacks are what the `completionExecutor` builder method is for. Available in the latest version of the Anthropic Java SDK, it swaps the client's completion executor, which runs such callbacks, for one the application supplies:

```java
AnthropicClientAsync client = AnthropicOkHttpClientAsync.builder()
    .fromEnv()
    .completionExecutor(Executors.newVirtualThreadPerTaskExecutor())
    .build();
```

Virtual threads need Java 21 or later; earlier versions use `Executors.newCachedThreadPool()`.

The shop already has a pool for reminder emails, but it should not be passed here. Closing the client shuts down an `ExecutorService` given this way, so that executor must not serve other clients or other parts of the application.